**Worked example: adding a calendar event from a team channel with Claude Tag**

Priya has set up a calendar connector in her own Claude account, and her organization has personal connectors available in Claude Tag channels. A personal connector is a tool tied to one person's Claude account, such as a calendar, inbox, or issue tracker. In the team channel she writes:

```
@Claude add Thursday's launch review to my calendar
```

Since the request needs her calendar, Claude first shows a prompt that Priya alone can see. It offers three answers:

- **Allow.** Claude posts its responses directly. Before posting, it checks each response and holds any that look sensitive for Priya to review, although the check can miss things.
- **Allow with review.** Priya sees every response and approves it before it posts.
- **Don't allow.** Claude leaves her connectors unused for this request.

Priya picks Allow with review. Claude makes the change in the calendar under her name, just as it would in a direct message (DM), and shows her its reply. Once she approves, the reply appears in the channel, where everyone can read it like any other.

Her teammate Marcus then asks Claude in the thread to move that event in Priya's calendar. He cannot direct that work. Priya's connectors serve only her requests, and nobody else in the thread can steer what Claude does in them.

Had Priya changed her mind while the task was running, she could have ended it by selecting Stop under the message in which Claude said it was going to use her connectors.